**Q: Can Anthropic tell from the `User-Agent` which deployment of self-hosted Claude Managed Agents a request came from?**

Not from that header. The server sets `User-Agent` on every model call and every request to list models, and it names the server software and its version without identifying your deployment. Where it reaches Anthropic, as it does on calls to the Claude API and to Microsoft Foundry, Anthropic can use it to count usage of self-hosted Managed Agents. That doesn't make Claude API calls anonymous, though: on those calls, the credential the server presents identifies your organization.